**Walking through every store and printing its memories**

A tool that visits each memory store on Claude Models on Google Cloud (Anthropic managed) and prints the memories and versions inside can run with `roles/claude.viewer`, or with the User or Admin role. Two IAM permissions are at work. Inside a store, `GET /v1/memory_stores/{memory_store_id}/memories` and `GET /v1/memory_stores/{memory_store_id}/memory_versions` return lists, yet they are authorized by `memoryStores.get`. The opening call that finds the stores, `GET /v1/memory_stores`, is the only one covered by `memoryStores.list`.